Loading, caller access and input validation are configured tool by tool in the Claude API, through optional fields placed on each entry in `tools`. On-demand loading comes from `defer_loading`, caller restrictions from `allowed_callers`, and conformance of names and inputs to the definitions from `strict`. Three more fields complete the group: `input_examples` for sample inputs, `eager_input_streaming` for fine-grained input streaming, and `cache_control` for a prompt-cache breakpoint. Collectively they are the tool definition properties. Tools that you define yourself are covered along with Anthropic-provided ones, though which properties a given tool accepts depends on its type.